**A missing report during async tool calls**

Two async tool calls are running through the Claude API. One finishes, Claude writes up the outcome, and then it calls `wait` for the other. The application looks for a `text` block and finds none. One cause is that the report counts as text written before a tool call, which some Claude models can return in a different block type, the `thinking` block. Those models leave that block empty when `thinking.display` has its default value.